**Where the in-sandbox log is, and what writes it**

To see what happened inside a sandbox in the claude-quickstarts Daytona demo, read `/tmp/runner.log` within that Daytona sandbox. The log belongs to the runner, whose job is to take the per-session sessions token out of `ANTHROPIC_WORK_SECRET`, decode it, build a client from it and then call `handle_item()`. The same file appears unchanged in the `modal/` demo. Its name is `sandbox_runner.py`.